Unintended command execution was the risk behind a safeguard added in Claude Code 2.1.160. Certain file writes could otherwise lead to it, so the release put a prompt in front of them. The prompt appears before Claude Code writes to the `~/.config/git/` directory or to the shell startup files `.zshenv`, `.zlogin` and `.bash_login`.